**Q: Which Claude Code events cover logins, MCP server connections, and plugin installs? Names and fields, please.**

Three OpenTelemetry events cover these signals:

- `auth` records `/login` and `/logout` commands, with `action`, `success`, and `error_category`.
- `mcp_server_connection` records an MCP server connect or failure, with `status`, `server_name`, `is_plugin`, and `error_code`.
- `plugin_installed` records a plugin install and its source, with `plugin.name`, `marketplace.name`, and `marketplace.is_official`.

On `mcp_server_connection`, `server_name` and the error message are omitted unless you set `OTEL_LOG_TOOL_DETAILS=1`, so enable that variable if your rule depends on the server's name.